The morning after a database restore, analysts at a retail chain notice that their scheduled inventory summary never arrived. The platform team, which operates self-hosted Claude Managed Agents, had paused scheduled deployments and turned off idle cleanup for the rollback. A test session ran a command and clients were reconnected, so the team considered the job finished.

Two return-to-service steps were still open. The first is to check when it's safe to turn idle cleanup back on, since turning it off was part of preparing for the restore. The second applies when you paused scheduled deployments: ask their creators to unpause the ones that they still want.

Here the team would contact the analyst who created the inventory deployment, along with the other creators, and let each of them unpause what remains useful.